**Q: Can I limit who gets to invoke a tool in the Claude API? Ideally I'd let sandbox code drive the browser toolset and my MCP tools.**

The `allowed_callers` property restricts which callers can call a tool. It's used for programmatic tool calling, where code running in the code execution sandbox calls your tools.

Neither of your targets allows that setup, however. `mcp_toolset`, the MCP connector's tool type, doesn't support `allowed_callers` at all. The browser use toolset `browser_toolset_20260801` and the computer use toolset `computer_toolset_20260801` accept only `["direct"]`, meaning calls made by the model in a `tool_use` block; a code execution caller there is rejected with an `invalid_request_error`. The wait tool doesn't accept the property either. Other tools, including user-defined ones, do support `allowed_callers`.